A Claude application going into large-scale production should look hard at how fast its embeddings provider responds. Since Anthropic supplies no embedding model, the provider is an outside vendor, and two figures describe its speed: how quickly embeddings are looked up, and the latency measured from end to end. Together these make up the selection factor known as inference performance, which matters especially for deployments of that size.